**Q: Capitec's engineers must be pushing a lot more code now that they use AI tools. How does the bank keep review from becoming a bottleneck?**

Capitec, one of South Africa's largest banks by client volume, puts Claude in front of its human reviewers. Anthropic's customer story on Capitec reports that commit and pull request volume at the bank has grown roughly tenfold. Because of that growth, Claude screens every code commit before a person reviews it, and it sends at least half of them back for falling short of the bank's standards. Human review has not been removed: the story describes Claude's check as happening before a senior engineer sees the commit.